# How to give a coordinator both specialists and an advisor (Claude Managed Agents, Python)

A coordinator is a Claude Managed Agents agent that delegates work to specialist agents. An advisor is a stronger model that the coordinator's primary thread can consult mid-turn. Both go in the same `multiagent.agents` array, so one session can delegate and consult.

**1. Set up.** The typed roster shape needs `anthropic>=0.121.0`, and the calls use the `managed-agents-2026-04-01` beta header.

**2. Choose a form for each roster entry.** The three forms can be mixed:

- a plain string holding a specialist's agent ID
- `{"type": "agent", "id": ..., "version": 3}`, which names a specialist together with a version
- `{"type": "advisor", "model": ...}`, which names the advisor model, at most once per roster

**3. Create the agent.** Replace the shortened IDs with your specialists' real IDs.

```python
import anthropic

client = anthropic.Anthropic()
BETAS = ["managed-agents-2026-04-01"]
WORKER_MODEL = "claude-sonnet-5-5"
ADVISOR_MODEL = "claude-opus-5-5"

client.beta.agents.create(
    name="research_coordinator",
    model={"id": WORKER_MODEL},
    system="Delegate research to your specialists, then synthesize their reports.",
    tools=[{"type": "agent_toolset_20260401"}],
    multiagent={
        "type": "coordinator",
        "agents": [
            "agent_01Res...",  # a specialist, by id
            {"type": "agent", "id": "agent_01Aud...", "version": 3},
            {"type": "advisor", "model": ADVISOR_MODEL},  # the advisor
        ],
    },
    betas=BETAS,
)
```

The advisor model must be permitted as an advisor, and its pairing with the agent's own model must be one the platform allows. An ineligible pairing returns a 400 from `agents.create`.

**4. Settle the advisor before starting sessions.** Each session locks in its advisor at creation. If you later name a different advisor on the agent, sessions created afterward use it, while a session already running keeps the original.